`execution_identity` is an agent field that names the IAM role used by Claude Managed Agents scheduled deployments (beta) on Claude Platform on AWS. Each run creates its session as that role in your AWS account. Creating a deployment for an agent that lacks the field returns a 400 error. The value has this shape:

```json
{"type": "aws_role", "role_arn": "arn:aws:iam::123456789012:role/example-role"}
```